`pc.describe_index(index_name).status["ready"]` reports whether a Pinecone index has finished initializing. In the Claude Cookbook tutorial "Claude RAG agents with LangChain v1" (March 14, 2024, Python, pinecone-client 3.1.0), the client `pc` polls this value once per second after creating the index. Next, `pc.Index(index_name)` connects to the index, and `index.describe_index_stats()` shows its dimension and vector count.

```python
import time

while not pc.describe_index(index_name).status["ready"]:
    time.sleep(1)
index = pc.Index(index_name)
time.sleep(1)
index.describe_index_stats()
```